**The self-check script in the mcp-builder skill's SDK v2 guide**

The self-check script is the way that the Node/TypeScript SDK v2 guide of the mcp-builder skill, in Anthropic's anthropics/skills repository, says to verify an MCP server. It starts the built server, calls its tools as a client would, and exits non-zero on any failure. The guide says to run it after every change, along with `npm run build`:

```bash
npm run build && npm run smoke
```

The guide supplies an example script, and its tool names and assertions are meant to be adapted to the server being tested.